Viewing notification logs and working with custom sounds on the Vybit notification platform each have their own group of tools in Claude's integration. Four tool names refer to logs and two refer to sounds:

```
logs_list
log_get
vybit_logs
subscription_logs
sounds_list
sound_get
```

The word vybit in `vybit_logs` is Vybit's term for a notification endpoint. These six tools are published on the Claude marketplace listing for the Vybit Notifications plugin.